To keep a virtualenv or conda environment active across the Bash commands Claude Code runs, put the activation in a shell script and point `CLAUDE_ENV_FILE` at it. Before every Bash command, the script's contents execute in the very shell process that runs the command, which is why its exports carry through. PowerShell commands also get the variables starting with Claude Code v2.1.296, subject to conditions. In a settings file, write the absolute path, because no shell expands `~` or `$HOME` there.

```json
{
  "env": {
    "CLAUDE_ENV_FILE": "/home/you/claude-env.sh"
  }
}
```